**Telling whether a sentinel ended the response**

After registering a bail-out marker like `<CANNOT_REVIEW>` in `stop_sequences`, your code needs a way to learn that the marker is what stopped generation. The Claude API reports this on the response: the `stop_reason` field reads `stop_sequence`. A response cut off by the token ceiling reads `max_tokens` instead. In Anthropic's Python SDK, where `r` is the returned message, the check looks like this:

```python
if r.stop_reason == "stop_sequence":
    print("sentinel fired, generation halted")
```